Reducing what can go wrong with an agent's third-party API key in Claude Managed Agents (beta) involves two choices. First, issue a key with just the permissions the task requires, because every action the key permits is open to the agent. Second, keep the secret out of request bodies, which are often assembled from content the agent is handling; a header is where most services expect the key. On an `environment_variable` vault credential, the second choice means enabling only `header` in `injection_location`.